Clicking **Refresh** on a linked cloud account had become a habit for the administrator of a dental-lab order tracker. He expected the company's Claude Platform organization to be linked each time, and one day it wasn't.

In the Verification Portal, a refresh doesn't always link a Claude Platform organization. When it doesn't, the text on screen decides the next move, so he should read it before doing anything else:

| Message | Action |
| --- | --- |
| “No Claude Platform organization was found for this account” | If the organization was created recently, click **Refresh** again in a few minutes. |
| “The Claude Platform organization on this account is already managed under another Verification Portal profile” | Sign in as an admin of that organization, or contact Anthropic support. |

Support is reached at https://support.claude.com/en/articles/9015913-how-to-get-support.